Priya is drawing a network diagram for a logistics company that has just rolled out Claude Desktop on third-party (3P) against Amazon Bedrock. She needs to know where the arrow for employees' chats should point.

It points at one place. When Claude Desktop on 3P is configured with Amazon Bedrock, Google Cloud's Agent Platform, or Microsoft Foundry, the app sends conversation content only to the inference endpoint that the organization configured, meaning the provider address that serves the model.

Her diagram should not imply that the story ends there, because what happens to the content at the endpoint depends on the provider. For her Bedrock deployment, the cloud provider governs data handling. A sister company on Microsoft Foundry would draw something different: the Claude models behind a Foundry endpoint run in an Anthropic-operated service, so conversation content still reaches Anthropic-operated infrastructure.